The vendor-agreement-review skill, part of the commercial-legal plugin in Anthropic's claude-for-legal repository, produces a review memo meant to let a lawyer act in one pass. Each issue in the memo carries a severity, an explanation of its business impact, a proposed fix and, if one is needed, an escalation call. For the fixes, the skill asks for specific redline language, meaning actual proposed contract wording, and rules out vague advice such as "consider revising."